A daily token ceiling for a Claude workspace can be placed only on a group of models. In the Rate Limits API, `tokens_per_day` is settable when the entry's `group.type` is `model_group`, alongside `tokens_per_minute`, `requests_per_minute`, `input_tokens_per_minute`, `input_tokens_per_minute_cache_aware`, and `output_tokens_per_minute`. Other groups are narrower: batch traffic (`batch`) is capped solely through `requests_per_minute`, and web search (`web_search`) solely through `tool_uses_per_second`. This Python call to Set Workspace Rate Limits, which Claude Platform on AWS doesn't offer, caps an example batch group:

```python
import anthropic

client = anthropic.Anthropic()  # Admin API key in ANTHROPIC_API_KEY

client.organization.workspaces.rate_limits.update(
    "rlt_01EyY8kq14eviKJPgepbgBH4",
    workspace_id="wrkspc_01JwQvzr7rXLA5AGx3HKfFUJ",
    limits=[{"type": "requests_per_minute", "value": 100}],
)
```